Signed C2PA Content Credentials come attached to supported image, video and audio files downloaded through the Files API on the Claude API. They apply to files that Claude produces with the code execution tool, and files created by skills are included. The condition has three parts: the file is in a supported image, video or audio format, Claude generated it, and the download happens on the Claude API.